Clicking through the Claude Console for each issuer and rule does not suit an engineer who wants Workload Identity Federation settings stored as infrastructure as code, applied by a CI run, or repeated in another organization. The arrangement for those goals is to trust one workload with the `org:admin` scope, using a single rule that a person creates in the Console. From then on, the workload looks after federation issuers and all workspace-scoped federation rules by calling the Claude Admin API.